Kenji, a support engineer, has asked Claude to rewrite two troubleshooting pages in his company's docs repository. He rarely touches the docs and worries about committing Markdown that fails the checks the writers have set up.

The Redocly plugin for Claude has a skill for this moment, `recheck-lint`. It applies when writing or editing Markdown in a project whose `redocly.yaml` has either a `recheck` block or a `recheck/*` preset in `extends`. Kenji's repository has a `recheck` block, so the condition is met. The skill tells Claude to run this command on the touched files before committing them:

```
redocly recheck
```

For Kenji, the touched files are the two rewritten pages, and the check comes ahead of the commit. Creating or tuning the `recheck` block itself is handled by a separate skill in the plugin, `recheck-config`.